During last month's incident, a security operations analyst spent the opening hour hunting through consoles just to learn what one compromised account had touched. She wants a way to show her manager how slow that was.

Michael Moore of Anthropic, in his December 2026 article "Seven security projects for defenders to start now," gives a first step for the project he calls building observability that agents can use. Pick the 10 questions you would need answered in the first hour of an incident, and time how long each takes today. His examples include what an identity touched in the last 30 days, which hosts talked to an address, and who owns a service and what breaks if it is turned off.

Anthropic's previous post recommended collecting logs centrally, keeping them well beyond 90 days, and giving agents read-only access. The longer project makes that data complete and accessible.